An account brief prompt for Claude Cowork asks Claude to research one company and save a one-page summary. This example targets an account named Northwind:

```
Build a one-page account brief on Northwind. Pull from Salesforce, recent news, the 10-K, their exec LinkedIn posts, and our last call notes. Cover what they do, what's changed in the last quarter, where we fit, and three openers for the first call. Save it to the account folder.
```

It names the inputs, the sections to cover, a time window and the place to save the result. The prompt works with or without the Sales plugin.